**What can I hook into to track delegated work in Claude Code?**

I use subagents and agent teams heavily and want my own script triggered as work starts and wraps up.

**Answer:** Five hook events cover that ground. For subagents, which run tasks in isolated contexts, `SubagentStart` fires when one is spawned and `SubagentStop` fires when one finishes. For tasks, `TaskCreated` fires while a task is being created through `TaskCreate`, and `TaskCompleted` fires while a task is being marked as completed. For agent teams, `TeammateIdle` fires when a teammate is about to go idle.

Match the event to what you are tracking: the life of a subagent, the status of a task, or a teammate's activity.